**The admin Routines setting for Claude Code on the web**

The Routines on/off setting is the control that admins use to turn Routines on or off for Claude Code on the web. Its location changed in the Claude Code 2.1.280 release of September 22, 2026, which placed it under Admin settings → Capabilities → Remote sessions. The Claude Code admin page was updated in that release to link to the setting's new place.